The newsletter tool at a community theater has been working for a season: Claude drafts announcements and sends them through a Go service that uses the SDK's automatic tool loop. After one email goes out with the wrong curtain time, the manager wants to confirm every send, and the developer fears a rewrite.

No rewrite is needed. An application already built on the Anthropic Go SDK's tool runner (`BetaToolRunner`, beta) can put its approval gate inside the tool's handler, the Go function passed to `toolrunner.NewBetaToolFromJSONSchema` that does the tool's work. The send handler asks the manager first and mails the announcement only after a yes.

Inspection and validation have their own route. Step the runner with `NextMessage()`, or iterate with `All()`, and read each message as it arrives. A new project that needs human approval from day one is a case for a manual loop.